Forgetting the workspace ID while setting up command-line access to Claude Platform on AWS goes unannounced, because the `ant` CLI raises no error over it. Routing to this Anthropic-operated service depends on having two variables in place, `AWS_REGION` for the region and `ANTHROPIC_AWS_WORKSPACE_ID` for the Claude workspace, and it applies to all commands but `ant beta:worker`. The check that confirms the configuration is the following command:

```bash
ant auth status
```